**Q: There's a spreadsheet of Claude model rates in our wiki from last quarter. Good enough for sizing savings?**

It isn't. In Claude API cost optimization, per-model prices always come from Anthropic's live Pricing page, never from remembered rates, and an old internal copy has the same weakness. Two pages are required reading before any saving is sized: the Pricing page and the platform guide "Optimizing for cost and intelligence". Per-model figures change with each model release, and they can't be generalized: the price of a cache read, for instance, differs by model. Where a fetched page disagrees with a measured figure you've seen quoted elsewhere in the workflow, the page wins. List both pages, with fetch dates, at the top of your report.